Lena, a UI designer, is laying out the confirmation window for an app that installs local Model Context Protocol (MCP) servers in one click. Long commands break her layout, so she cuts them off with an ellipsis, hides the arguments, and drops the cautionary text as clutter.

Each of those choices conflicts with SEP-1024, the MCP proposal created on 2025-07-22. Before running any command that installs or configures a local MCP server, a client supporting one-click configuration MUST display a clear consent dialog that shows three things:

- the exact command that will be executed, with no truncation
- all arguments and parameters
- a clear warning that the operation may be potentially dangerous

Lena needs a layout that fits the full command and its arguments and keeps the warning. SEP-1024 is a historical record; the current MCP specification is authoritative.